Saying "whatever you think is best" is one way to handle too many questions from Claude during guided feature work, meant only for a user who truly has no preference. A more specific opening request and constraints explained upfront are the other two fixes. All three come from the README of the Feature Development Plugin (feature-dev) for Claude Code, which gives them for Phase 3, the Clarifying Questions phase of `/feature-dev`.